**Server-side, client-side, or hand-written: routes to a second model**

Server-side fallback is one of three ways to retry a benign Claude API request that was declined. Client-side fallback is the second. The third is the developer's own code, which detects the refusal and sends the request to a second model. All three have the same aim, an answer from a model other than the one that refused. Server-side fallback never retries some categories, and the client-side middleware handles only calls to the beta Messages methods.